**Send the message first or open the stream first?**

*Beginner question about Claude Managed Agents in TypeScript. I'm writing a basic loop that handles custom tools. My instinct is to send the prompt and then start listening. What does the skeleton look like?*

Reverse the order: in the basic streaming loop, open the stream before sending the `user.message`. Then iterate with `for await` and switch on `event.type`.

```typescript
const stream = await client.beta.sessions.events.stream(session.id);
await client.beta.sessions.events.send(session.id, {
  events: [{ type: "user.message", content: [{ type: "text", text: "Run the tests." }] }],
});

loop: for await (const event of stream) {
  switch (event.type) {
    case "agent.custom_tool_use":
      // handle according to event.evaluated_permission
      break;
    case "session.status_idle":
      if (event.stop_reason.type !== "requires_action") break loop;
      break;
  }
}
```

The message is therefore sent while the stream is already live.